**Questions and answers: internal context in Anthropic's CLUE platform**

*What is internal context, and why does a security alert need it?*
Alerts reach analysts as isolated signals, for example a configuration change, a failed login or an unusual API call. Clear signals emerge once the event is joined to facts about the organization: the user's identity, their current work, and whether the activity fits their team's patterns. Jackie Bow, technical lead of Anthropic's Detection Platform Engineering team, calls this internal context "the missing piece" for contextualizing alerts to an environment.

*How does CLUE get that context?*
CLUE (Claude Looks Up Evidence), the detection and response platform that Bow's team built, connects to Anthropic's systems via tools. When an alert fires, Claude can look in Slack for discussion of planned maintenance, consult the data warehouse for baseline behavior, and read code repositories to understand a service's real function.

*Could an outside security product do the same?*
Anthropic says external security platforms would never be able to access this institutional knowledge, and it names internal context as CLUE's real differentiator.

*What does working across internal systems look like in a real task?*
The team demonstrated a data governance check on whether three contractors had accessed documents they shouldn't have during the past two months. Bow estimated at least half a day for the manual version, which involves querying access logs, cross-referencing permissions and reviewing document classifications. In CLUE, Claude planned the work, generated the queries and finished in minutes, returning a summary and recommendations with every query visible.

*Why does this team's work matter to the rest of Anthropic?*
Anthropic states that its Responsible Scaling Policy links product releases directly to security commitments, which means that Bow's team has a part in determining what the company can safely ship.